A plain CSV stored in the job seeker's own folder is where the Recruiter BFF plugin for Claude records job applications. Saying "I applied to X" or "add this to my tracker" concerns that record, and asking "what's in my pipeline" concerns the report on where applications stand. One skill both maintains the file and reports on the pipeline, and it is named application-tracker.